**I'm new to the Claude marketplace and came across a plugin called Does It Make Sense? From the name, I'm guessing it looks at something I've already built and checks it against what I was aiming for. Is that about right?**

Yes, that matches how its marketplace listing describes it. According to the listing, the Does It Make Sense? plugin, made by Lex from SigmaStudioz, does three things. It explains an existing build. It traces what the build actually does back to the end goal. And it recommends refinements, with two qualifiers attached: they are evidence-backed, and they stay within scope. The listing's own wording is: "Explain an existing build, trace actual behavior back to the end goal, and recommend evidence-backed refinements within scope."